Ravi has a working caching layer in his Claude Code session and wants to try a completely different design, keeping the current conversation untouched in case the idea fails. He considers condensing the chat first, thinking that this will give him a fresh track.

It won't. The Summarize options in Claude Code's rewind menu (opened with `/rewind`) keep him in the same session and compress context, like a targeted `/compact`. They fit when the problem is space.

To branch off while preserving the original session intact, he runs this inside the session:

```
/branch
```

Alternatively, he starts from the shell:

```
claude --continue --fork-session
```

Either route lets him explore the new design while the original session remains as it was.